As a rule, zero data retention (ZDR) is unavailable for Claude Managed Agents, which is in beta, and a workflow run falls under the same rule as the rest of the product. A workflow run is the execution of a program that an agent wrote to run many agents and combine their output. Exactly one exception is listed, and it names both a kind of deployment and a ZDR arrangement: self-hosted Managed Agents under Legacy ZDR.